The longer a Claude conversation runs, the more response quality tends downward. A remedy is to shrink what the model is actively working from by putting a concise summary in place of the older material. Claude Platform's name for that replacement is compaction, and the beta variant that the API triggers at a configured token count is known as threshold compaction.